**Built-in GitHub connector approvals in Claude Desktop v3.6556.1**

The built-in GitHub connector in third-party deployments of Claude Desktop was changed in v3.6556.1 (2026-10-22) to ask before every call of `issue_write`, `sub_issue_write`, `pull_request_review_write`, `add_reply_to_pull_request_comment` and five write tools that `toolsets` can enable. In that release an exact `toolPolicy` key, or `"*"`, could still allow them. `actions_run_trigger` got a stricter rule: it asks before every call whatever `toolPolicy` says, although `toolPolicy` can still block it. A later release made `pull_request_review_write` ask every time even when `toolPolicy` allows it.